Claude Platform on AWS is the AWS option whose vision (image input) availability equals the Claude API's: both the Messages API and Claude Managed Agents are available, with no added restriction noted. The other two AWS options, Amazon Bedrock and Amazon Bedrock (bedrock-runtime), accept base64 image sources only. For Messages API requests they also limit each image to 5 MB in base64-encoded form and allow a lower total request size.